Two to four seconds is the typical latency between actions that the Claude marketplace listing reports for Android-MCP. Latency here means the wait that separates one action on the Android device from the following one. The listing writes the range as "2-4s" and files it under the feature name "Real-Time Interaction" for this open-source MCP server, which bridges AI agents and Android devices.